put-page-online is the part of the WeInc plugin for Claude that applies when a page, artifact or HTML is already in the chat. It is meant for requests like "put this online", "publish this page", "host this" or "give me a link to share this". According to the plugin's listing, it takes that exact page and saves it to WeInc.